Acquiring new users is one of the benefits Anthropic lists for developers of plugins, the connections between Claude and apps or tools. The claim is that fewer people drop off at sign-up when a Claude user trying a product for the first time has an easier way in. Anthropic attributes this benefit to Sign in with Claude, its beta sign-in option launched on December 16, 2026.